The `plugin_limit_exceeded` error code comes from the Claude Tag API, a beta available only to Claude Enterprise organizations. It arrives with status `400` when a request that adds a plugin to a Bundle holds more than 200 distinct plugin IDs. An added plugin is one that the Bundle doesn't already hold. The check applies only to requests that add, so a Bundle's `plugin_ids` list that is already longer than 200 can still be sent back unchanged or shortened.